Tracing that patches `httpx`, such as OpenTelemetry's `HTTPXClientInstrumentor` or Sentry's `HttpxIntegration`, silently stops seeing Claude API traffic once a Python project moves from `anthropic` 0.x to 1.x. The cause is a change of HTTP library. Releases in the 0.x line sent requests through `httpx`, while 1.x sends them through that library's maintained fork, which is named `httpx2`.